**The two webhook hops in the MCP Events GitHub example**

The GitHub example in MCP SEP-3415 (Events extension, created 2026-10-05) contains two webhook hops that are unrelated to each other. The first runs from GitHub to the MCP server and uses GitHub's native repository webhooks. It is configured on the server side and lies outside the extension. The second runs from the MCP server to the forward proxy, and it is the MCP webhook that a client registers with `events/subscribe`.